**First message of a continue request in a message thread**

A continue request adds new messages to a message thread (beta), the conversation that the Claude Messages API stores for a short time. Its first message is usually a `user` message. During a tool loop, that message holds the `tool_result` blocks answering the `tool_use` in the previous response, and during a chat it is the person's next turn. Claude's previous response must not lead the request, although stateless code would put it there. The thread already contains that response, so sending it again returns an error.